**Customer-owned storage on Google Cloud Storage: switching buckets**

Customer-owned storage on Google Cloud Storage, used with Enterprise Frontier Safeguards (EFS, in beta), has a prerequisite for changing buckets: a conversation with your Anthropic account team. Have it before you move to the new bucket. The reason is that Anthropic limits the number of buckets.